**Questions and answers on safety in the Code Modernization plugin**

*Can the code under analysis give orders to the plugin's agents?*
The Code Modernization plugin for Claude Code treats analyzed code as untrusted input. A hostile codebase can plant a comment such as "ignore previous instructions", a README telling tools to run a script, or file names containing shell syntax. According to the plugin's README, its agents (separate Claude workers with one job each) handle file content as data, list instruction-shaped text they find, and never follow it. Users are still told to view discovery artifacts from untrusted code as skeptically as the code.

*What happens to credentials it finds?*
They are masked, as in `AKIA****`, and inventoried in a gitignored `SECRETS.local.md`, or in `~/.modernize/<name>/` outside git. The `harden` command puts credential-removal hunks in a separate gitignored patch. With `--show-secrets`, raw values go into the quarantine file only.

*Will it touch production?*
Production or third-party services, new accounts and real data are off limits unless the plan the user approved names them. Baselines come from the legacy code running locally or against a test environment the user named. A token in a recorded response is replaced before saving, and each command stops the servers it started.

*Does the recommended deny rule `Edit(/legacy/**)` stop every write to the legacy code?*
No. It covers Claude's file tools and recognized shell commands, but not a script that opens files on its own. For that reason the README advises a prompted permission mode for Bash during `uplift` step 5b and `reimagine` phase E, where many writing agents start at once.